**Q: I thought the ordering rule for tool results only applied inside one message. So to get around `` `tool_result` blocks must come before other content `` with async tools, I split my screenshot into a separate user message just ahead of the result. Same 400. Why?**

Splitting doesn't help, because the Messages API merges consecutive `user` messages. Your screenshot message and the following message are treated as one, and the image is still ahead of the late result. A late result is a `tool_result` for an async call that arrives after the call's first, running result.

Text in a directly preceding `user` message has the same effect as an image. Put the screenshot after the results, or drop it from the request. If you recombine everything into one `user` message, place its `tool_result` blocks ahead of the image.